**Stating a version and a beta when archiving a thread on Amazon Bedrock**

The values `2026-10-21` and `managed-agents-2026-04-01` appear as header values in Anthropic's sample call for archiving a Claude Managed Agents session thread on Amazon Bedrock, a beta operation named Archive Session Thread. The date string is sent in `anthropic-version`, and the beta name is sent in `anthropic-beta`, a header typed as an array of beta names. The endpoint marks each of these headers as optional.

```
anthropic-version: 2026-10-21
anthropic-beta: managed-agents-2026-04-01
```